**An unparseable classifier response in auto mode**

Sometimes the model that classifies actions for Claude Code's auto mode does answer, but with a response that can't be parsed. Auto mode then has no decision and blocks the action. A second attempt usually goes through. To investigate, start `claude --debug` and perform the same action again so that details land in the debug log. You can recognize this failure by its wording:

```text
Auto mode could not evaluate this action and is blocking it for safety — run with --debug for details
```